After a small hand edit to a slide's markup, a consultant finds that the whole presentation is corrupted, and it was the only copy. The PowerPoint XML Reference, part of the Pitch Agent's pitch-deck skill in the anthropics/financial-services repository, describes this risk: direct XML editing can corrupt PowerPoint files if not done carefully.

It names three reasons. PowerPoint XML has interdependencies, namely relationship files and content types. Invalid XML or missing relationships can corrupt the entire file, so the damage is not limited to the edited slide. Shape IDs must also be unique across each slide.

Its rule follows from these hazards: "**Always work on a backup copy** — never edit the original file directly." For the consultant, that means duplicating the deck before touching any XML and making every edit in the duplicate, so that the original is still intact if an edit breaks the file.